**Side by side: a reading configuration and a writing configuration**

In self-hosted Claude Managed Agents, a session can begin with a Git repository cloned in its sandbox. That suits two kinds of job: reviewing code or answering questions about it, and producing changes on a branch that a team reviews. The server's settings file can be written for either. Files that belong to no repository need neither setup and are moved in and out of the session instead.

*Reading only*

```yaml
git:
  allowed_hostnames:
    - github.com
```

With the host listed and `allowed_push_refs` left out, access to GitHub is read-only. This is enough for a request such as "explain how the billing module handles retries."

*Reading and writing*

```yaml
git:
  allowed_hostnames:
    - github.com
  allowed_push_refs:
    - refs/heads/agent/
```

The added entry ends in `/`, so it opens all branches below `agent/`. An agent may push `agent/fix-tests` and may not push `main`.

*Risk that only the second file carries.* Agents can force push to the branches it allows, and a force push can erase history. Blocking that is possible only on the Git host, so protect important branches there.

*Risk that both files share.* A repository can hold skills in its `.claude/skills` directory, and whoever can commit to the repository can use them to instruct the agent. Leaving out push access doesn't change that. Setting `git.repository_skills` to `false` doesn't hide the skills either: the server merely stops pointing agents to them, and agents can still read the files. Under either configuration, check the list of people with commit access before you attach the repository.